Cowork scheduled tasks and Claude Code cloud scheduled tasks get different treatment in the Compliance API. The remote session list, one of the read-only endpoints available to Claude Enterprise organizations, returns the cloud runs of Cowork scheduled tasks. It does not return most runs of Claude Code cloud scheduled tasks. One exception applies on the Claude Code side: the list can return a run that belongs to a project in the new projects experience.